**Why Claude Desktop on Linux rejects a policy file**

Pieter looks after Debian workstations for an engineering group. To let his colleagues in the admin group adjust the Claude app's configuration, he made its policy folder group-writable. Since then the app acts as though no policy exists.

On Linux, where Claude Desktop is in beta, the app's policy lives in `/etc/claude-desktop/managed-settings.json`, a root-owned file holding the policy keys as a JSON object. Claude Desktop refuses the file when anyone other than root can write to it, and the same check applies to the folder that contains it. Pieter has to remove write access for everyone but root from both the file and `/etc/claude-desktop`.

He should also keep two files apart in his mind. This Claude Desktop policy file is separate from Claude Code's managed settings file, and Desktop policy keys go in the former.